An associate at an investment bank wants to know what will land in her folder if she asks Claude to value a public company from its projected cash flows. The answer is in the dcf-model skill, part of the model-builder agent plugin in Anthropic's financial-services GitHub repository. It tells Claude to deliver one Excel file named `[Ticker]_DCF_Model_[Date].xlsx` with two sheets.

The DCF (discounted cash flow) sheet holds the complete model with Bear, Base and Bull cases and three sensitivity tables at the bottom. The WACC (weighted average cost of capital) sheet holds the cost of capital calculation. The listed key features are a case selector taking 1, 2 or 3, a consolidation column with INDEX/OFFSET formulas, color-coded cells, cell comments on all inputs and professional borders. The repository's README says such output is a draft for review by a qualified professional.